**Q: I remember the Moda plugin for Claude having maybe five or six canvas tools. Is that about right?**

The number is higher. Moda's listing in the Claude marketplace shows twelve tools that start with `canvas_`:

- `canvas_apply_markup`
- `canvas_create`
- `canvas_delete`
- `canvas_edit`
- `canvas_edit_image`
- `canvas_import_pages`
- `canvas_list`
- `canvas_read`
- `canvas_screenshot`
- `canvas_search`
- `canvas_share`
- `canvas_update`

They form the largest group in the plugin's tool list, three times the size of the four-tool `brand_` group. The prefix matches how the listing describes the product, since it says Moda gives Claude "a real design canvas" for presentations, sales collateral, and marketing assets.